A newsroom developer named Tomás inherited an agent from a colleague and wants to know whether it can search the web and which sites are listed as allowed or blocked.

He can read this through the Anthropic Terraform provider, which is in public beta. Its `anthropic_beta_agent` data source retrieves a Claude Managed Agents agent by the required `agent_id`:

```hcl
data "anthropic_beta_agent" "newsroom" {
  agent_id = var.agent_id
}
```

The search settings sit in the nested block `tools.agent_toolset_20260401.configs.web_search`, which has five attributes. `enabled` is a Boolean. `allowed_domains` and `blocked_domains` are each a List of String. `permission_policy` is the permission policy for tool execution, and `user_location` is the approximate user location for search result localization. All five are read-only, so Tomás can inspect them in the data source but cannot set them there.